On a tutoring site, Dmitri has wired up Zoom's ready-made video interface. The page loads, but the call never starts, and he needs to know where to look first.

The `ui-toolkit/web` skill in the partner-built Zoom plugin for Claude (anthropics/knowledge-work-plugins repository) answers directly: when a session is not joining, check JWT authentication, which the skill calls the most common issue.

A JWT is a signed token, and the Zoom Video SDK UI Toolkit requires one. The skill marks server-side token generation as required and says never to expose the SDK secret client-side. The token reaches the toolkit through the `videoSDKJWT` field of the config passed to `joinSession`:

```javascript
const config = {
  videoSDKJWT: "your_jwt_token",
  sessionName: "my-session",
  userName: "John Doe",
  sessionPasscode: "",
  features: ["video", "audio", "share", "chat", "users", "settings"],
};
```

Dmitri should start with how his server generates that token.